**Claude Design and Claude Slides: an overview for teams**

Claude Design is Anthropic's tool for producing visual work by talking with Claude. A team member describes what they need, and the conversation yields an on-brand design, a prototype, or an interactive microsite. Presentations are handled separately: they now have a dedicated tool called Claude Slides. Slides turns notes, reports, or an existing conversation into an on-brand deck, which can then be exported as PowerPoint or PDF. Admins manage Claude Slides through its own setting in Organization settings > Artifacts.

*Plan availability.* Every major plan includes Claude Design: Free, Pro, Max, Team, and Enterprise. The default state differs between the two organizational plans. A Team organization has it on by default. An Enterprise organization gets it switched on by default on October 15, 2026, and an owner who wants it sooner can enable it ahead of that date.

*Two entry points.* People in an organization can reach Claude Design in two places. The first is inside Claude itself, in conversations and in the Artifacts tab, where it appears as the Design template. The second is standalone Claude Design, a separate site at claude.ai/design, which is closing. These two places are governed by two independent settings. An admin who enables the Design template has not enabled the standalone site, and an admin who enables the standalone site has not enabled the Design template.